A network engineer at a materials company was drafting setup notes for chemists. All traffic from company PCs passed through a proxy, and the company had its own root certificate, so she expected to write per-app instructions for entering both.

For the Claude Science desktop app on Windows, that was mostly unnecessary. The app follows the proxy configured in Windows proxy settings, and it trusts corporate root certificates installed for the whole computer. Most managed PCs therefore need no Claude Science configuration for a corporate network. Her checklist came down to confirming that the proxy was set in Windows and that the certificate was installed computer-wide.

The standalone app has since closed: access ended on December 16, 2026 (January 8, 2027 for Enterprise), and Claude Science is now part of Claude.